Most sessions of a bike-share company's fleet agent stop and wait before taking a dock offline. Sessions launched from the night-shift dashboard don't. That dashboard passes its own trimmed tool list each time it starts a session.

The trimmed list explains the gap. In Claude Managed Agents on Amazon Bedrock (beta), a session can override the agent's tools, and the override replaces them. The approval rules saved on the agent's tools are replaced along with everything else.

To close the gap, the dashboard code has to put the policy that holds each call for a person's approval into the override itself:

```json
{"type": "always_ask"}
```

It goes on the toolset's `default_config.permission_policy` and on each per-tool `configs` entry in the override that names another policy. Both spots matter, since an entry's own policy wins over the toolset default.